**We estimate cost with token counting before each send. Can that payload keep its old shape?**

I figured counting is lenient because nothing gets generated. Moving to Claude API version `2026-10-21`.

**Answer:** It can't. The Messages API breaking changes in `2026-10-21` cover three places: `POST /v1/messages`, token counting, and each request inside a Message Batch created with `2026-10-21`. A `document` block placed directly in an `assistant` message, or a `text` block with non-empty `citations` in a `user` message, has to be fixed in the payload you count as well as the one you send. Review whatever code builds your batch requests too, because every request in the batch is held to the new rules, including the removal of `temperature`, `top_p`, and `top_k`.